To keep GitHub API calls authenticated from Claude Code's sandbox while withholding the npm token entirely, four pieces work together: a denied `NPM_TOKEN`, a masked `GITHUB_TOKEN` whose `injectHosts` names `api.github.com`, `tlsTerminate` so the sandbox proxy can substitute the real value, and that same host in `allowedDomains`. Project and local settings files lose their `mask` entries, so avoid them here. The two variable entries live under `sandbox.credentials.envVars`:

```json
{"sandbox": {"credentials": {"envVars": [{"name": "NPM_TOKEN", "mode": "deny"}, {"name": "GITHUB_TOKEN", "mode": "mask", "injectHosts": ["api.github.com"]}]}, "network": {"tlsTerminate": {}, "allowedDomains": ["api.github.com"]}}}
```